Defining tools, resources and prompts with MCP is taught in one part of Claude Academy's course "Claude with Google Cloud's Vertex AI". That part also handles the client side: MCP clients as a topic, implementing one, accessing resources and working with prompts in the client, plus a lesson on the server inspector. MCP is the abbreviation of Model Context Protocol, and the module carries that full name, "Model Context Protocol".